# Worked Example: Running `/competitive-analysis` on a Company

Suppose an analyst wants a competitive analysis of a fictional company, Acme, using the research-agent demo from Anthropic's repository anthropics/claude-agent-sdk-demos. The demo's `/competitive-analysis <company>` slash command is built for this job, and it also accepts a product. Its definition sits in `research-agent/.claude/commands/competitive-analysis.md`.

**Step 1: supply the name.** The file's frontmatter, its opening metadata block, describes the command and its input:

```markdown
---
description: Perform competitive analysis on companies or products
argument-hint: "<company or product name>"
---
```

The analyst enters:

```
/competitive-analysis Acme
```

The prompt's first line is "Perform a comprehensive competitive analysis on: $ARGUMENTS", where `$ARGUMENTS` is the placeholder for the user's input, here Acme.

**Step 2: gather the evidence.** The command directs the agent to use multiple researcher subagents, the helpers in this demo that gather information from the web. Between them they are to cover Acme's website and official materials, news and press coverage, industry analyst reports, user reviews and feedback, and financial information. That last item applies only if the information is public.

**Step 3: shape the report.** The result has to serve three uses: a 1-page summary for an executive briefing, a detailed analysis with the full findings, and a comparison matrix setting Acme against its competitors.

**Step 4: save it.** The command names `files/reports/` as the destination and asks for clear naming. Its sample pattern is `competitive_analysis_[company]_[date].txt`, so in this case Acme would fill the `[company]` slot and a date would fill `[date]`.